The head of a marketing agency's creative team wants to learn whether her designers start from scratch or build on earlier work. Her current method is a monthly poll in the team chat that half the staff ignore.

Her platform engineer can pull the numbers from the Compliance API instead. Every new Claude Design project produces a `design_project_created` activity (object `DesignProjectCreated`):

```http
GET /v1/compliance/activities?activity_types[]=design_project_created
```

The record holds `design_project_id` and a `creation_method` with one of four values: "direct", "duplicate", "remix", or "template_from_project". The optional `project_type` separates a "project" from a "template" or a "design_system". Counting records by these two fields gives her the breakdown. A page of results can hold fewer than `limit` activities while `has_more` is `true`, so the engineer keeps paging until `has_more` is `false`.